During setup, an outside counsel types a filing deadline from memory, and it doesn't match a document he pasted minutes earlier. The cold-start-interview skill in the product-legal plugin, part of Anthropic's claude-for-legal repository, tells Claude to catch this kind of conflict. When a user states a rule citation, statute number, case name, deadline, threshold, jurisdiction or registration number that Claude can sanity-check, the check happens before the fact is written into the configuration.

If the answer conflicts with Claude's understanding or with pasted material, Claude surfaces it and asks the user to confirm. The skill's example reads: "You said the threshold is X; my understanding is Y — can you confirm which goes in the profile? `[premise flagged — verify]`"

The reason given is that a wrong fact written into CLAUDE.md, the plugin's configuration file, propagates into every future output.